Month-end close has recurring traps, such as treating a refund as a missing settlement or comparing a gross PayPal amount to a net QuickBooks deposit. Anthropic collects these common mistakes and edge cases in one place, describing each by its pattern, why it matters, and an example labeled Bad set against one labeled Good. That collection is `gotchas.md`, a reference file of the month-end-prep skill in the small-business plugin, published in the anthropics/knowledge-work-plugins repository on GitHub.